**Q: Can my MCP server's spans land in the same trace as the Anthropic SDK tool call that triggered them?**

Yes, provided the trace context reaches the server. With OpenTelemetry tracing, the Anthropic SDK's tool span is the current span for as long as the SDK is calling an MCP tool. If the MCP client library puts the trace context in `_meta`, a server that reads it there can add its spans to your trace beneath that tool span.

Support depends on the MCP client library:

- The Python `mcp` package sends the context from version 2.0, and the C# `ModelContextProtocol` package sends it too.
- The TypeScript, Go, Java, Ruby, and PHP MCP SDKs don't send it on their own.